The compiler keeps rejecting imports in a warehouse-inventory tool written in Rust. Its author is adding a Claude agent and has been guessing where the parameter structs live, trying one path after another.

The Anthropic Rust SDK organizes the types for Managed Agents (beta) by resource: each type sits in the module of the resource it belongs to. The types for `client.beta().vaults()` are in `anthropic::types::beta::vaults`. Agent types are in `anthropic::types::beta::agents`, and environment types are in `anthropic::types::beta::environments`.

```rust
use anthropic::types::beta::agents::AgentCreateParams;
use anthropic::types::beta::environments::{
    BetaCloudConfigParams, EnvironmentCreateParams,
};
```

Knowing which method he is calling tells him which module to open: a call on `client.beta().agents()` points to the `agents` module. For the exact name of a type within a module, he looks in the crate's source code instead of guessing.